# Runbook: daily check of Safety Notices

**Scope.** This runbook is for the person on duty at an organization that uses the Safety Cases API (beta, under Anthropic's Compliance API). A Safety Case is an item from Anthropic that your team has 7 calendar days to investigate and answer. A Safety Notice is a message from Anthropic that concerns one or more Safety Cases or the organization overall, and it can set a time for an answer.

1. **Fetch new notices.** Call `GET /v1/compliance/review/notices` with `created_at[gte]` set to the largest `created_at` read so far, and with `order=asc`. Notices never change, so they have no `updated_at` or `order_by`.
2. **Finish the list.** Read every page, then save the new largest `created_at`.
3. **Skip duplicates.** Results can repeat, so compare each `id` with the ones already handled.
4. **Route by `kind.type`.** For `response_requested`, respond to the Safety Case. For `question`, contact your Anthropic account team. For `warning`, pass the warning to the team. Accept any kind you don't recognize, because Anthropic can add more.
5. **Open each named Safety Case.** For every entry in `case_ids`, send `GET /v1/compliance/review/cases/{case_id}`, for example with `rvc_01Hq3Zt8KpWv5NcR2yLbXs7D`. The object has `type` `compliance_review_case`. Check `status` (such as `{"type": "open"}`), `workspace_id`, `policy_categories` (such as `["cyber"]`), and `enforcement_action`, which can be `null`. It also carries `id`, `organization_id`, `created_at`, and `updated_at`. The `transcripts` entries give each flagged message's `item_id` and `user_profile_id`.
6. **Review open Safety Cases separately.** An empty notice list doesn't mean that nothing is due. A Safety Case with no file in your Case bucket gets no automatic reminder, so check your own list of open Safety Cases too.